An engineering lead at a security startup has several language models to choose from and no method beyond intuition. Doppel, as described in Anthropic's customer case study, picks models by testing them. For each main workload, its Applied Cyber team of red-team and blue-team specialists keeps two things: a golden dataset of labeled examples, and a sealed holdout set that models are never tuned against. The selection rule then depends on the job. For high-volume work such as alert triage, the team sets an accuracy bar first and afterward picks the model with the best cost-performance tradeoff. The most capable models go to the hardest problems. In Doppel's self-healing phishing detection system, the highest accuracy bar applies to diagnosing why a detection failed.